**After Claude's cache search comes up empty across its 20 blocks, does it give up on the whole request?**

That depends on how many breakpoints the request has. When prompt caching finds no matching entry in the 20-block lookback window behind a `cache_control` marker, checking stops. The exception is a request with another explicit breakpoint, where checking resumes from that one.

Consider a 35-block request marked only on block 35, after an earlier turn wrote an entry at block 15. The search covers blocks 35 through 16, finds nothing and ends in a miss. Mark block 15 as well, and a second window opens there and finds the earlier turn's entry. A request can hold up to 4 breakpoints.